**Attaching `conv_42` to one traced Messages request in Java**

A conversation ID such as `conv_42` is supplied call by call in Anthropic Java SDK tracing, so it goes with the request it describes. The value is wrapped twice: first in tracing request options, then in the general request options passed beside the Messages parameters, `params`.

```java
var tracing = OpenTelemetryRequestOptions.builder().conversationId("conv_42").build();
var message = client.messages().create(params, RequestOptions.builder()
    .openTelemetry(tracing)
    .build());
```

The method that takes the ID is `conversationId(...)` on the `OpenTelemetryRequestOptions` builder.